Aisha, a frontend developer, taps the escape key out of habit to clear whatever is on screen. Twice this week, Claude stopped following up on her pull request right after she did.

The follow-up is a watch, Claude Code's ongoing work on a pull request after `/ship`'s review or after `/steward`. Pressing `Esc` or `Ctrl+C` ends it, both at the prompt and while Claude is working. Stopping the task in `/tasks` ends it too. The `Stopped watching` line then gives the reason `the watch was cancelled`. Before v2.1.331 the wording is `its check-in was cancelled`, where a check-in is what Claude's messages call its work on the pull request.

One keypress is safe: an `Esc` that closes the `/tasks` list leaves the watch running. After an accidental cancel, Aisha types the command that the `Stopped watching` line gives, if it gives one.